**Can Claude actually write a legal research memo, or will I just get a pile of links to read myself?**

Claude Cowork can produce a structured legal research memo with citations, and Claude Academy has a use case called "Legal research" that walks through it. The goal of that walkthrough is a memo with a question presented, a short answer, a discussion grouped by authority and a list of open issues, rather than a list of links. Claude Academy lists the use case at about 10 minutes. It covers adding a plugin, connecting tools, setting a working folder, running the prompt, and then saving and scheduling the workflow.